`anthropic-version` is a request header of List Workspace Rate Limits, the Claude API endpoint that lists a workspace's rate limits. The example curl requests for Claude Platform on AWS and for Google Cloud (Anthropic managed) both send it with an identical value:

```bash
-H 'anthropic-version: 2026-10-21'
```

The two platforms differ in base URL and authentication, SigV4 signing on AWS and a Google Cloud access token on Google Cloud, but this header line matches.